**How to Create, Edit and Turn On a Skill in the Claude Apps**

Skills teach Claude repeatable workflows suited to the way a person works. Anthropic's December 18, 2025 update made them simpler to create. The steps below cover building one and putting it to use in the Claude apps.

1. **Confirm the prerequisites.** Code Execution and File Creation must both be enabled, because skills depend on them.

2. **Pick a way to build the skill.** One option is to describe what the skill should do and let Claude help build it. Another is to write the instructions directly. When the workflow is complex, two further routes are available: uploading skill folders, or using the skill-creator.

3. **Revise it if needed.** Claude can also help edit a skill that already exists, so a first draft does not have to be rewritten by hand.

4. **Read the preview before enabling.** Previews, new with the December update, display the full contents of a skill. Their purpose is to let a user understand exactly what a skill does before switching it on.

5. **Enable the skill.** In the Claude apps, skills are enabled in Settings > Capabilities > Skills. Users who would rather not build their own can browse the skills directory and enable a skill from the same settings location.